**Q: Can Claude Science be used with data that isn't allowed to leave a lab's machines?**

Anthropic's Claude Science adoption roadmap says the local-daemon model, in which Claude Science runs locally, is the design that makes it deployable where a SaaS product would not be. It names groups working with NIH-controlled data, patient-level data, or sponsor IP that cannot leave the lab's machines.

That claim comes with a condition. Quality, IT security and data privacy should review three things before the first scientist points Claude Science at a controlled-data folder: the install footprint, the network allowlist and the compute-dispatch targets. The roadmap advises scoping this governance in parallel with the rest of the foundation phase.